**Matching hook logs to telemetry for the same prompt**

An observability engineer, Kwame, looks after agents built with the Claude Agent SDK for TypeScript. He has two data streams: log lines written by the team's hooks (code that runs on session events) and prompt-level events collected through OpenTelemetry. To find which hook activity belongs to which prompt, he joins the streams by timestamp, and the join breaks when prompts arrive close together.

Version 0.3.196 added a `prompt_id` field to hook input payloads. Its purpose is correlating hook events with OpenTelemetry prompt-level events.

Kwame changes each hook to read `prompt_id` from the input that it receives and to write that value into its log line. His dashboard can then link hook records to the OpenTelemetry prompt-level events by that identifier instead of by time. Hooks running on SDK versions before 0.3.196 do not receive the field.